No second request is needed when C# code wants Claude's parsed reply along with a header value and the request id. The Anthropic C# SDK delivers all three from one Claude API call made through `client.WithRawResponse`. On the returned object, the body becomes a `Message` via `await response.Deserialize()`, the request id is `response.RequestID`, and headers come from `response.TryGetHeaderValues(...)`.

```csharp
using var response = await client.WithRawResponse.Messages.Create(new MessageCreateParams
{
    Model = "claude-opus-5-6",
    MaxTokens = 1024,
    Messages = [new UserMessageParam { Content = "Summarize HTTP in one line." }],
});

Console.WriteLine(response.RequestID);
if (response.TryGetHeaderValues("anthropic-ratelimit-requests-remaining", out var values))
{
    Console.WriteLine(string.Join(", ", values));
}

Message message = await response.Deserialize();
Console.WriteLine(message.ID);
```